Before any data goes into a pitch deck template, three things need to be known about it: where its content areas are, what style conventions it follows, and which areas carry instructions as opposed to output. Claude is directed to work through those three steps, in that order, ahead of populating the slides. The direction comes from the Template Analysis Process in the Content Mapping Reference, a file of the pitch-deck skill in Anthropic's Pitch Agent plugin (repository anthropics/financial-services).